**FERPA is about school records, so it doesn't really reach AI chatbots, right? I was going to use whichever tool I like to look at my students' results.**

That is mistaken. Claude Academy's AI Fluency for K-12 Educators course teaches that data protections like FERPA apply to AI tools too. Its guidance is to use only district-approved tools for anything that involves student information, and your students' results fall into that category. Find out which tools are actually approved for this data before you bring it to AI. Choosing the right tool and the right data is part of what the course calls Delegation, the upfront decision about what to hand to AI and what to keep.